tl;dv, a meeting intelligence platform, changed what it delivered to customers after integrating Claude. According to the Claude case study on tl;dv, customers no longer got only simple meeting summaries. They received customized reports that identified trends across weeks' worth of meetings at once and provided concrete recommendations. The case study says this depth of analysis moved tl;dv from a basic transcription service to a business intelligence tool.